Coaches using a Go swim-club app ask Claude to turn lap times into a spreadsheet they can download. The developer needs Claude to run code and needs to locate the file afterwards.

The code execution tool fits. In the Anthropic Go SDK, `CodeExecutionTool20260521Param` is non-beta, is used on `client.Messages.New`, and returns a `BashCodeExecutionToolResultBlock`. Since `b.Content` is a union that can hold a result or an error, the app checks `b.Content.Type` first. Files that Claude wrote are listed in `b.Content.Content`, one `FileID` each.

```go
case anthropic.BashCodeExecutionToolResultBlock:
    if b.Content.Type == "bash_code_execution_result" {
        for _, output := range b.Content.Content {
            fileIDs = append(fileIDs, output.FileID)
        }
    } else {
        fmt.Println("error:", b.Content.ErrorCode)
    }
```

Each ID is fetched with `client.Files.Download(ctx, id, anthropic.FileDownloadParams{})`. When another tool in the request lists code execution in its `AllowedCallers`, output can arrive as a `CodeExecutionToolResultBlock` instead.